**Lowering `max_list_cost` on an existing Claude Managed Agents session: what's the floor?**

The floor is the list cost the session has consumed so far, and the new cap has to exceed it. Matching it exactly isn't enough. The current cap sets no limit in either direction, so a replacement may be smaller or larger.

`max_list_cost` is expressed in cents ("500" is $5). Suppose a session has a cap of "1000" ($10) and has consumed $4 of list cost. A new cap of "500" is valid because $5 is more than $4, and "3000" is valid too. Neither "400" nor "300" qualifies. All of this applies only to a session that currently has a budget. Claude Managed Agents is in beta.